**Organization-wide ownership of a Linked billing connection**

In Linked billing, part of the Claude Platform OAuth beta, a connection lets an app bill Claude API requests to a customer's Claude organization. The whole organization owns that connection. The person who approved the app does not, so the connection stays if that person leaves. Management happens on the Linked platforms page in the customer's Claude Console. Any member with the Admin or Billing role can view the app's cost this month there, set a spend cap, or disconnect the app by clicking it, choosing **Unlink**, and confirming in the dialog box.